One setup step can be skipped when evaluating the Text-to-SQL with Claude cookbook with Promptfoo: there is no need to run `npx promptfoo@latest init`. The reason is that the `evaluation` directory under `capabilities/text_to_sql` in Anthropic's claude-cookbooks repository already holds an initialized configuration file, named `promptfooconfig.yaml`.